**Fields of Claude Code's `keybindings.json`**

`~/.claude/keybindings.json`, the Claude Code keyboard shortcut file, holds one JSON object with three fields. `bindings` is an array of blocks, and each block names a `context` (the place where the keys apply) and a `bindings` map from keystrokes to actions. `$schema` is an optional JSON Schema URL for editor autocompletion. `$docs` is an optional documentation URL.

```json
{
  "$schema": "https://www.schemastore.org/claude-code-keybindings.json",
  "$docs": "https://code.claude.com/docs/en/keybindings",
  "bindings": [
    {
      "context": "Chat",
      "bindings": {
        "ctrl+e": "chat:externalEditor"
      }
    }
  ]
}
```